**How many times can one long answer pause?**

There may be many pauses in a single turn, so an overnight job that generates book-length text with Claude needs a stopping point chosen by its developer. The job checks its own limit before each resuming request and ends the turn's processing once that limit is hit, rather than following every token that arrives. Each served request is billed, which makes a budget for the turn part of the plan. Setting a limit for the turn is a best practice of Resumable Messages, the beta enabled through `resumption-2026-10-08` on the Claude API.